In Claude's Skills API, a workspace marks the edge of isolation for custom Skills, the folders of instructions, scripts and resources that you upload yourself. Giving every tenant of a multitenant platform a workspace of its own therefore cuts that tenant's Skills off from all other tenants. An organization gets up to 1,000 workspaces by default and asks its account team when tenant isolation calls for more. On Claude Platform on AWS and on Claude Models on Google Cloud (Anthropic managed), the cloud provider's IAM decides workspace access, so review those access rules before counting on workspaces for separation.